During code review, a staff engineer blocks a pull request. A teammate has changed the team's Model Context Protocol (MCP) server so that bad tool arguments come back inside the tool result with `isError: true`, and the reviewer worries that this departs from the wire format.

MCP proposal SEP-1303 (created 2025-08-05, status Final) addresses that concern. A result with `isError: true` is a Tool Execution Error, and the SEP states that using it for input validation failures is backwards compatible: the protocol structure is not altered, and the change only clarifies behavior that was ambiguous. The ambiguity lay in the 2025-06-18 tools specification, which classed "invalid arguments" as a Protocol Error (a standard JSON-RPC error) and "invalid input data" as a Tool Execution Error.

The teammate can cite the SEP for the rationale. Because later protocol changes are not reflected in it, the reviewer should check the current specification and changelog too.